**Calling Update Bundle with curl**

Update Bundle, the Claude API's beta Claude Tag endpoint for editing a Bundle (a named set of access for Claude in Slack), can be called like this:

```bash
curl https://api.anthropic.com/v1/organizations/claude_tag/bundles/$BUNDLE_ID \
    -H 'Content-Type: application/json' \
    -H 'anthropic-version: 2026-10-21' \
    -H 'anthropic-beta: experimental-claude-tag-2026-10-21' \
    -H "Authorization: Bearer $ANTHROPIC_API_KEY" \
    -d '{}'
```

`$BUNDLE_ID` stands for the Bundle's identifier, and the API key travels as a bearer token in the `Authorization` header. The body `{}` names no fields, and fields left out are unchanged.